**Q: Can I choose exactly which part of a Claude prompt gets cached, or does the system always decide?**

You can choose. Prompt caching in the Claude Messages API can be enabled in two ways, and the one for your case is explicit cache breakpoints. A breakpoint marks where the cached prefix ends, and you set one by placing `cache_control` directly on an individual content block. The prefix up to and including that block is what gets cached.

The alternative, automatic caching, uses a single top-level `cache_control` field and puts the breakpoint on the last cacheable block for you. Pick explicit breakpoints when you need fine-grained control over exactly what is cached.